A customer pays through Stripe on Friday and receives a QuickBooks-driven reminder on Monday. Anthropic's invoice-chase skill, in the Small Business plugin, uses that case to describe its single most damaging failure, one that embarrasses, appears careless and hits reliable payers. To prevent it, settlements in PayPal, Stripe, Square and Shopify are checked across all connected processors ahead of any drafting, and a recent payment is flagged "possibly paid — verify" with no reminder drafted. The step is called the paid-in-the-last-14-days check.